**How to answer `skills/list` on an MCP server**

These steps follow SEP-2640, the MCP Skills Extension proposal (created 2026-04-23). It is Final and kept as a historical record, so check the current Model Context Protocol specification for changes made since. A skill here is a directory containing a `SKILL.md`, with each file exposed as an MCP resource.

1. **Implement the method.** Once your server declares the `io.modelcontextprotocol/skills` extension, `skills/list` is mandatory. It returns the skills you serve, and returning none is permitted.

2. **Accept the request.** It arrives as JSON-RPC and may carry a pagination `cursor`:

```json
{"jsonrpc": "2.0", "id": 4, "method": "skills/list", "params": {}}
```

3. **Return the required `skills` array.**

```json
{
  "jsonrpc": "2.0",
  "id": 4,
  "result": {
    "resultType": "complete",
    "skills": [
      {
        "uri": "skill://git-workflow/SKILL.md",
        "frontmatter": {
          "name": "git-workflow",
          "description": "Follow this team's Git conventions for branching and commits"
        },
        "resources": [
          {
            "uri": "skill://git-workflow/SKILL.md",
            "digest": "sha256:a1b2c3d4...",
            "size": 2314
          }
        ]
      }
    ]
  }
}
```

4. **Fill in all three entry fields.** Set `uri` to the resource URI of the `SKILL.md`. Copy that file's YAML frontmatter verbatim into `frontmatter` as JSON. Put the skill's files in `resources`, which is either an array or the string `"dynamic"` for generated content.

5. **Describe each file.** Every array item needs its own `uri`, a SHA-256 `digest` (written above with a `sha256:` prefix and shortened) and a `size`, which counts the bytes of the file's raw content.

6. **Paginate between skills.** Paging works as it does in the base protocol's list methods. Include `nextCursor` in the result when more entries remain, and the client sends that value back as `cursor`. Keep each entry whole, because one skill's `resources` set never spans two pages.